**My Claude plugins aren't showing up in Claude Code. What should I check?**

Start with the version: plugin sync needs Claude Code v2.1.273 or later. Next, check how you're signed in. Plugins you installed, and plugins your organization distributed to you, sync when Claude Code is signed in with your Claude account. They don't sync when it uses an API key or runs on a cloud provider such as Amazon Bedrock.

Timing matters as well. The sync happens once each time Claude Code starts, so a plugin added mid-session arrives at the next start. If you originally signed in on an older version, sync begins within a few hours, or right away if you run this again:

```
/login
```